Suppose a project calls Claude Opus 5.6 through the Claude API and needs a form of thinking that is used with effort levels. Effort levels are the steps of the effort parameter, which balance cost and quality. The feature that matches this description is adaptive thinking. Anthropic explains its setup and shows Claude Opus 5.6 examples at `https://platform.claude.com/docs/en/build-with-claude/adaptive-thinking.md`, a different page from the one for extended thinking and `budget_tokens`.